**One opt-out for non-essential Claude Code traffic, and its two gaps**

To stop usage metrics, error reports and session quality surveys in Claude Code without a separate switch for each, set `CLAUDE_CODE_DISABLE_NONESSENTIAL_TRAFFIC`, which covers all non-essential traffic. WebFetch will keep checking hostnames against Anthropic's safety blocklist afterward, and official plugin marketplace auto-install is unaffected too. Each has a dedicated opt-out: `CLAUDE_CODE_DISABLE_OFFICIAL_MARKETPLACE_AUTOINSTALL` for the marketplace, and `skipWebFetchPreflight` in settings for WebFetch. Remote Control can become unavailable as a side effect, because the broad variable turns off feature-flag evaluation as well.